Priya runs a translation agency and wants an agent that consults the team's saved terminology notes without ever changing them. Her first idea was a line in the prompt asking it not to edit anything.

Claude Managed Agents on Amazon Bedrock (a beta API) handles this in the memory toolset, `memory_toolset_20261030`, the tools through which an agent uses memory stores attached to its session. Three of them read: `memory_list`, `memory_read` and `memory_search`. Four write: `memory_write`, `memory_str_replace`, `memory_append` and `memory_delete`. An entry with `type` alone enables all seven, so Priya disables the four writers in the `tools` array of `POST /anthropic/v1/agents`:

```json
{
  "type": "memory_toolset_20261030",
  "configs": [
    {"name": "memory_write", "enabled": false},
    {"name": "memory_str_replace", "enabled": false},
    {"name": "memory_append", "enabled": false},
    {"name": "memory_delete", "enabled": false}
  ]
}
```

The reading tools are offered only when the session has a `memory_store` resource. A writing tool would also need a store attached `read_write`.